**I figured the transcribed words in the Zoom Video SDK for Web arrive through `caption-status`, so that's the event I should render from. Have I got that right?**

That is the wrong event; the words arrive through `caption-message`. As the Zoom plugin's live transcription guide in Anthropic's knowledge-work-plugins repository describes it, `caption-message` fires when transcription text is received, and its payload contains the text, the speaker and the done flag, which separates final text from interim text. The `caption-status` event fires when status changes, and its payload contains the language and the enabled state.

```javascript
client.on('caption-message', (payload) => {
  const { text, displayName, done } = payload;
});

client.on('caption-status', (payload) => {
  const { autoCaption, language } = payload;
});
```

Render captions from `caption-message`, and use `caption-status` to follow settings such as the caption language name (`language`) and whether auto-captioning is enabled (`autoCaption`).